CrowdSec is the subject of one listing among the Claude marketplace's plugins (claude.com/marketplace/plugins). The listing calls it an "operational skill" and names four kinds of work: installing, configuring, operating and debugging CrowdSec. The parts of CrowdSec that the description mentions include cscli, LAPI/CAPI, the hub and bouncers.